**Beginner question: what is a "short-term API key" on Claude Platform on AWS, where does it come from, and whose permissions matter?**

It is a time-limited token that you send as `Authorization: Bearer <token>`. AWS publishes token-generator libraries for JavaScript, Python and Java. Each one reads your AWS credentials through the standard provider chain and returns the token.

The permissions that matter belong to the IAM principal (the AWS identity) whose credentials generate the token. It needs the API key authentication permissions. Those are the same IAM permissions as a principal that signs with SigV4, including the two STS actions `sts:GetWebIdentityToken` and `sts:TagGetWebIdentityToken`, plus `aws-external-anthropic:CallWithBearerToken`. A principal set up only for SigV4 signing therefore needs that last action added.